**Why would a single Claude Managed Agents session involve GitHub credentials in two places? I see `vault_ids` and `authorization_token` in the same Ruby call.**

They serve two separate connections. The `authorization_token` field belongs to the `github_repository` resource and is the token for the repository being mounted. The vault, a store of credentials attached with `vault_ids: [vault.id]`, holds the credential for the GitHub MCP server.

```ruby
session = client.beta.sessions.create(
  agent: agent.id,
  environment_id: environment.id,
  async_tools: {type: "enabled"},
  vault_ids: [vault.id],
  resources: [
    {
      type: "github_repository",
      url: "https://github.com/org/repo",
      mount_path: "/workspace/repo",
      authorization_token: "ghp_your_github_token"
    }
  ]
)
```

So when you edit this beta Ruby SDK call, put the mount's token inside the resource hash, and keep the MCP credential in the vault that the session references by ID.